With two tickets due before lunch, Sofia, an engineer on a logistics company's web team, doesn't want to sit watching the first one's tests before she starts the second.

Claude Code on desktop supports working this way for code hosted on GitHub, according to Anthropic's announcement of February 20, 2026. Sofia works on the first task in a Claude Code session, opens a pull request (PR), and moves on to the new task. In the background, Claude Code monitors the PR for the original task and attempts to fix failures in its CI checks, the automated continuous integration tests; this is the auto-fix option, which she enables. The goal is that the PR is ready to merge by the time she switches back, or is already merged automatically if she has enabled auto-merge.